`OptimizedCapture` is the example class that the Zoom plugin in anthropics/knowledge-work-plugins uses for its buffer pre-allocation tip for Zoom Video SDK raw capture. It derives from `IZoomVideoSDKRawDataPipeDelegate`, keeps the RGB buffer as a member, computes the needed size as width × height × 3 bytes, and reallocates only when that size changes rather than on every frame.

```cpp
class OptimizedCapture : public IZoomVideoSDKRawDataPipeDelegate {
    unsigned char* m_rgbBuffer = nullptr;
    int m_bufferSize = 0;

    void onRawDataFrameReceived(YUVRawDataI420* data) override {
        int size = data->GetStreamWidth() * data->GetStreamHeight() * 3;
        if (size != m_bufferSize) {
            delete[] m_rgbBuffer;
            m_rgbBuffer = new unsigned char[size];
            m_bufferSize = size;
        }
    }
};
```